Amara, an operations analyst at a publishing house, is laying out a spreadsheet of memory stores and needs to know which columns Terraform can fill. The `anthropic_beta_bedrock_memory_stores` data source in the Anthropic Terraform provider, which is in public beta, returns its results in `items`. Each entry has seven read-only attributes:

- `id`, the store's unique ID (`memstore_...`)
- `name`, the human-readable name for the store
- `resource_arn`, the ARN of the store itself
- `created_at`, when it was created
- `updated_at`, when it was last changed
- `archived_at`, when it was archived
- `created_by_me`, whether the caller of the list request created it

All are Strings except `created_by_me`, which is a Boolean. Amara should expect some blank cells: `archived_at` is null for a store that hasn't been archived, and `resource_arn` is null for a store created without one.